**Can I set up command sandboxing from Python code?**

I'd like my agent's commands sandboxed and its network access limited, configured in the program itself. What does the Python Agent SDK offer, and must I fill in every field?

**Answer:** Use `SandboxSettings`, the type for enabling command sandboxing and configuring network restrictions programmatically. It is a `TypedDict` declared with `total=False`, so you supply only the keys you need:

```python
class SandboxSettings(TypedDict, total=False):
    enabled: bool
    autoAllowBashIfSandboxed: bool
    excludedCommands: list[str]
    allowUnsandboxedCommands: bool
    network: SandboxNetworkConfig
    ignoreViolations: SandboxIgnoreViolations
    enableWeakerNestedSandbox: bool
```

The `network` key takes a `SandboxNetworkConfig` with the network-specific settings. The `ignoreViolations` key takes a `SandboxIgnoreViolations`, which chooses the sandbox violations to ignore. Both default to `None`. Sandboxing itself stays off until you set `enabled` to `True`, and it depends on platform support.